**Choosing the floor for `ClaudeRunnersBelowFloor`**

*Should the floor equal my replica count? I run a fixed set of self-hosted Claude Code runners.*

No, set it to about half your replica count, rounded up. `ClaudeRunnersBelowFloor` is the Prometheus alert for fixed fleets in Claude Code self-hosted environments (public beta, Team and Enterprise plans), and it fires when fewer registered, scraped runners than the floor are left for 10 minutes. The floor is the `2` at the end of the expression:

```yaml
expr: (count(claude_code_self_hosted_runner_info{namespace="claude-runners"}) or vector(0)) < 2
```

With three replicas, leave it at `2`. The alert then fires when a single runner or none remains. A fleet of five replicas would use `3` by the same rule.